**Fetching the output of a finished MCP task**

Running a request as a task does not change the form of its eventual output. Whatever structure the plain request would have produced is what comes back later, so a tool invocation made with `tools/call` still yields a `CallToolResult`. The response type is therefore open-ended in TypeScript notation:

```typescript
{
  [key: string]: unknown;
}
```

Retrieval needs a `taskId` string and a task whose status is `completed`. The method is `tasks/result`, from SEP-1686 (Tasks, created 2025-10-20), which records the Model Context Protocol's experimental `2025-11-25` tasks feature for historical reference.